The Claude for Small Business partner webinar series, as Anthropic announced it, was to run from late September through November. Fourteen technology partners would each host one free, live webinar on their connector. Every session covers three things: what the connector can do inside Claude, how data moves between the tool and Claude, and a workflow that attendees run live before the session ends.